**Reference card: where Managed Agents outcomes run, and how SDKs name the one-call option**

*Purpose.* Choose outcomes when a Claude Managed Agents session should be told what the finished result looks like and how quality is measured, then left to evaluate and revise its work until it meets that target.

*Status.* The feature is part of the Managed Agents beta, whose header is `managed-agents-2026-04-01`. Three platforms carry it, each in beta: the Claude API, Claude Platform on AWS, and Claude Models on Google Cloud (Anthropic managed).

*Supported models, grouped by name.*

| Group | Model IDs |
|---|---|
| Fable | `claude-fable-5-2`, `claude-fable-5-1`, `claude-fable-5` |
| Mythos | `claude-mythos-5-2`, `claude-mythos-5-1`, `claude-mythos-5`, `claude-mythos-preview` |
| Opus | `claude-opus-5-6`, `claude-opus-5-5`, `claude-opus-5`, `claude-opus-4-8`, `claude-opus-4-7`, `claude-opus-4-6`, `claude-opus-4-5-20251101` |
| Sonnet | `claude-sonnet-5-6`, `claude-sonnet-5-5`, `claude-sonnet-5`, `claude-sonnet-4-6` |
| Haiku | `claude-haiku-5-5`, `claude-haiku-4-5-20251001` |

*Creating and starting together.* An outcome is defined by a `user.define_outcome` event, which can be sent to a session that already exists. It can also travel in the request that creates the session. Passing a single such event in the initial events parameter creates the session and starts work toward the outcome in one call. The spelling of the parameter depends on the SDK language:

| SDK language | Parameter |
|---|---|
| Java, PHP | `initialEvents` |
| C#, Go | `InitialEvents` |
| Other languages, including Python | `initial_events` |